**Q: I've got a server in my MCP config with its type set to `claudeai-proxy`, and Claude Code warns about it. I figured that was a normal server type I could use myself. Isn't it?**

It isn't meant for entries you configure. MCP (Model Context Protocol) server entries declare a type, and `claudeai-proxy` is a type that only claude.ai connectors use. When Claude Code finds it in your configuration, it warns that the entry:

```
declares type "claudeai-proxy", which only claude.ai connectors use
```

The fix is to remove that entry from your MCP config altogether.